**Mode 644 on the MCP tunnel server key**

Mode 644 includes the world-read bit, and the manual Docker Compose flow for MCP tunnels on Claude Platform (research preview) applies it to the server's TLS key after certificate generation. The proxy container runs as non-root UID 65532 and sees the key through a bind mount. Because the file belongs to a host user, the container can open it only when that bit is set.

```bash
chmod 644 data/tls.key
```